`credentials->update` on `$client->beta->vaults` replaces the token values of an existing vault credential in Claude Managed Agents (beta), for example after a token refresh. A vault stores MCP server credentials. In the Anthropic PHP SDK the credential ID is the first, positional argument, followed by `vaultID` and `auth`. The `auth` array carries the type and the new values, without repeating `mcp_server_url`, the token endpoint or the client settings.

```php
$client->beta->vaults->credentials->update(
    $credential->id,
    vaultID: $vault->id,
    auth: [
        'type' => 'mcp_oauth',
        'access_token' => 'xoxp-new-...',
        'expires_at' => '2026-05-15T00:00:00Z',
        'refresh' => ['refresh_token' => 'xoxe-1-new-...'],
    ],
);
```